**Turning an array of strings into a citable Claude document (Python)**

Meeting notes stored as a list of lines can become a document that Claude cites line by line through the Messages API. Wrap every string in a text block, then collect the blocks in a list. That list belongs in the `content` field of the document's `source`, and the `type` of that `source` is `"content"`, which marks a custom content document.

```python
lines = ["First chunk", "Second chunk"]

source = {
    "type": "content",
    "content": [{"type": "text", "text": line} for line in lines],
}
```

The resulting `source` goes into a `document` block that has citations enabled.